The support tool for a calendar-scheduling app should show staff which credentials are stored for a customer's integrations. The developer had planned a proxy that strips secret values out of each response before staff see it.

Claude Platform on AWS makes that filter unnecessary for vaults, the resources that hold credentials. Secret fields on a vault credential are write-only, and `GetVault` never returns them. The IAM action `aws-external-anthropic:GetVault` authorizes three reads:

```text
GET /v1/vaults/{id}
GET /v1/vaults/{id}/credentials
GET /v1/vaults/{id}/credentials/{id}
```

Granting it to the support tool's role lets the tool open a vault, list the credentials inside and read one credential without exposing its secret. Listing the vaults themselves at `GET /v1/vaults` is a separate action, `ListVaults`.